Keep it or update it? On Docker Compose, upgrading a Claude Enterprise MCP tunnel poses that question once per image. An image that was just rebuilt on the new release to include a forward proxy's certificate authority, and then pinned, is kept. Any other image gets the new digest. Only verified or self-built digests qualify, given that the daily renewal also runs the proxy image. The two values live in `.env` as `PROXY_IMAGE` and `TUNNEL_CLIENT_IMAGE`.